"Create custom printed products" is the tagline of a Claude marketplace plugin from VistaPrint. Someone who wants that plugin can find its page at claude.com/marketplace/plugins/vistaprint, where a button labeled "Add to Claude" adds it. The same page describes VistaPrint's printing services for small businesses and lists the tools that the plugin includes.